Maintainers of an open-source sheet music editor keep a shared spreadsheet where each person types in rough Claude Code hours. Three have Pro, two have Max, and one expects to move to a Team plan soon. They want a method that keeps working whichever plan someone holds.

OpenTelemetry export is that method, because it alone works on any plan. The Claude Code Analytics API won't help, as it doesn't return usage from Claude subscription sign-ins. Three options cover that usage:

| Option | Availability |
| --- | --- |
| OpenTelemetry export | Any plan |
| Analytics dashboard in claude.ai | Team and Enterprise plans |
| Claude Enterprise Analytics API | Claude Enterprise organizations only |

The Pro and Max maintainers qualify for neither the dashboard nor the Enterprise API. Setup guidance for OpenTelemetry monitoring is at `https://code.claude.com/docs/en/monitoring-usage`.